**Q: Do I have to type the exact words "tech debt" to bring up the tech-debt skill in Anthropic's Engineering plugin?**

No. "tech debt" is one of four trigger phrases that the skill's description lists. The other three are "technical debt audit", "what should we refactor" and "code health". The description also names three topics that trigger the skill when a user asks about them: code quality, refactoring priorities and a maintenance backlog. A question about which parts of a codebase to refactor first therefore falls within the listed triggers, even though it never uses the word "debt". These triggers appear in the `description` field at the top of `engineering/skills/tech-debt/SKILL.md` in the anthropics/knowledge-work-plugins repository.